**Q: Fallback retries in my Claude integration come back as 400s. Before I go through every parameter, is there a usual suspect?**

Look for fast mode first. A request sent with `speed: "fast"` is a common cause of a 400 error on the retry.

Client-side fallback is the beta SDK middleware that resends a refused request to the models in your list, and the retry carries the settings of the original request. That includes `speed: "fast"`, which the fallback model might not accept.

Read the error to see which field it names. The general rule for a 400 on the retry is to give that field another value on the fallback entry (that model's item in your list), or `null` to remove it.